A release-notes agent at a design-tool startup needs a token for the GitHub repository of its deployment. The team feeds the token in through an ordinary Terraform variable, saves a plan in one CI job, and applies it in the next. They assume that the token never lands in the saved file.

That assumption fails for an ordinary variable. A saved Terraform plan records the value of every variable that isn't ephemeral, so the token is stored in the plan.

The Anthropic Terraform provider (`anthropics/anthropic`) takes secrets like this one through write-only arguments, whose names end in `_wo`. They appear on vault credentials and on a deployment's GitHub repository. The fix is to declare each variable that supplies such an argument with `ephemeral = true`. Saved plans, and any state or plan artifacts in CI, should still be treated as secrets.